**Q: What number goes into `{seconds}` if I answered `wait` immediately? My deploy job is still going and has nothing to report.**

**A:** Use `0`. With async tools on the Claude Messages API, `{seconds}` is the number of whole seconds that your application held the `wait` call, meaning left it unanswered. You might not have held it because the response also called another tool. Since the message has no late result and the deploy call is still running, Anthropic's recommended `content` is:

```text
No news. The wait ended after 0 seconds.
```

After a 90-second hold, the same sentence would say `90`. When the message has no late result and no call is running, the recommended `content` is `No call is running.` instead. The API doesn't check either wording.